At a museum, a collections tool relies on an existing agent to answer curators' questions. The developer now wants the same agent to split large cataloguing jobs among many agents working in stages in the background.

In Claude Managed Agents this is a dynamic workflow, and setting it up has two parts. The `multiagent` field enables workflows, and a line in the system prompt says when to start a workflow run. Both belong to the agent configuration:

```json
{
  "system": "You help curators. Start a workflow run when a request covers hundreds of catalogue records.",
  "multiagent": {
    "type": "multiagent_20261001",
    "workflows": {"type": "enabled"}
  }
}
```

She updates the agent with `POST /v1/agents/{id}`. The change creates a new version, and running sessions keep their pinned one. For an agent managed with `ant apply`, she edits its file and re-runs the command, because an outside update makes the next `ant apply` refuse to run.